**Scaffolding evals from the wrong folder**

Bartholomew's repository keeps a Claude Code plugin in a subdirectory. Wanting a starter test suite, he runs `claude plugin eval init` from the repository root, and it stops with `<directory> is not a plugin or skill folder`, where `<directory>` is the folder he ran it from.

The `init` command writes the eval suite under the working directory. From a place that isn't a plugin's root, such as a home directory or a repository root like his, it would create an `evals/` directory the plugin never sees, so it stops instead.

He changes to the plugin's root, the directory holding `.claude-plugin/plugin.json` or the skill's `SKILL.md`, and repeats the command:

```shell
cd plugins/my-plugin
claude plugin eval init
```

To scaffold the suite somewhere else on purpose, he would pass `--eval-dir`.